# Effect of a HIPAA or FERPA restriction on trace export

HIPAA and FERPA data-handling restrictions with Anthropic override the content mode of Claude API OpenTelemetry destinations. For an organization with either restriction, a destination exports metadata and nothing more, even when it is set to Full content, the mode that normally includes prompts and responses. Three further items are omitted: `user.id`, the `custom_id` of batch requests, and refusal categories. The restriction has no effect on spans emitted by the Anthropic SDK.